**What stops a risk detection check from running up an unlimited bill?**

*I've operated enough batch jobs to distrust anything that runs on a schedule and calls a model. Before approving risk detection for our self-hosted Claude Managed Agents server, I need to know whether a ceiling exists and how it's measured.*

A ceiling exists. Risk detection checks stop at a daily spend limit of $2,000 USD, and that amount is measured at list prices. The spend comes from reviews of agent sessions, each of which calls Claude Haiku 5.5 through your server's inference provider; the provider bills you for the calls.

To bring costs down further, have an administrator select fewer agents to review. Administrators can also see the last completed check's cost on the **Risk detection** page.